**Design note: the Excel volunteer tracker Claude builds**

**Purpose.** In Claude Academy's volunteer management example, Claude replaces a nonprofit's scattered spreadsheets with one Excel workbook that works as a volunteer database.

**Structure.** The workbook has five interconnected tabs:

| Tab | Contents |
|---|---|
| Volunteer Directory | Contact information and roles |
| Hours Tracking | Monthly logs with auto-calculations |
| Training Tracker | Certification status with conditional formatting |
| Impact Dashboard | Summary metrics and charts |
| Reference Data | Dropdown lists and lookup tables |

Formulas produce automatic totals, visual indicators show status, and filtered views support reporting.

**Dependencies.** The tracker aligns with the volunteer roles defined in the role descriptions document that Claude writes alongside it. The other documents are linked too: the onboarding guide mentions those roles, and the communication templates borrow language from the volunteer handbook. A change to any one document therefore calls for a review of the related ones. Policy changes can go back to Claude as a request, such as "update the training timeline in the onboarding guide to reflect the new 6-week schedule".

**Growth.** Claude Academy advises sizing the first version to the program's current roles and volunteer numbers. When the organization wants to measure something new, the user asks Claude to "expand the tracking system to include [new metric]", and when a position is created, to "add materials for [new role]". Building in increments, with Claude maintaining consistency, is faster than creating everything at once or hiring consultants for each expansion phase.